# How to keep an MCP client's list of event types up to date

The MCP Events extension (SEP-3415, Final, created 2026-10-05) lets a client subscribe to things that happen in upstream systems. A server describes its event types through `events/list`, and that list can change while the server runs. These steps follow the design as accepted; the current MCP specification is authoritative for later changes.

**1. Check the server's capability.** Look for `listChanged` in the result of `server/discover`:

```jsonc
{
  "capabilities": {
    "extensions": {
      "io.modelcontextprotocol/events": { "listChanged": true },
    },
  },
}
```

A server that declares `true` sends `notifications/events/list_changed` in two cases: the set of event types changes at runtime, or the `description`, `delivery`, `inputSchema` or `payloadSchema` of a type changes. Loading a plugin, connecting a data source and adding a schema field are all triggers.

**2. Opt in.** The notification travels only on a `subscriptions/listen` stream, and only to clients that ask for it. Set the optional boolean that the extension adds to the `notifications` filter:

```typescript
export interface SubscriptionFilter {
  // Other existing fields...
  eventsListChanged?: boolean; // true = receive notifications/events/list_changed
}
```

**3. Read the acknowledgement.** If the server agrees to honor the request, `eventsListChanged` comes back in `notifications/subscriptions/acknowledged`. A server without `listChanged: true` leaves it out of the acknowledged filter.

**4. Refresh on each notification.** When `notifications/events/list_changed` arrives, the client SHOULD call `events/list` again and update its registry of event types. Code that already handles `notifications/tools/list_changed` or `notifications/resources/list_changed` follows the same pattern.